# How to Configure a Visual Studio Project for the Zoom Video SDK for Windows

These steps follow the Visual Studio configuration given by the Zoom plugin in Anthropic's knowledge-work-plugins repository. They cover the Zoom Video SDK, kept in an `SDK` folder, and the jsoncpp library, installed under `C:\vcpkg`.

**Step 1: Point the compiler at the headers.** Open C/C++ → General → Additional Include Directories. Enter two SDK paths, the header folder and its `helpers` subfolder, and one path for jsoncpp:

```
$(SolutionDir)SDK\h
$(SolutionDir)SDK\h\helpers
C:\vcpkg\packages\jsoncpp_x64-windows\include
```

**Step 2: Tell the linker where the libraries are.** Under Linker → General → Additional Library Directories, add one folder for the SDK and one for jsoncpp:

```
$(SolutionDir)SDK\lib
C:\vcpkg\packages\jsoncpp_x64-windows\lib
```

**Step 3: Name the libraries to link.** Linker → Input → Additional Dependencies takes two entries:

```
sdk.lib
jsoncpp.lib
```

**Step 4: Copy files after each build.** Go to Build Events → Post-Build Event → Command Line. The plugin's recommended event has two lines. The first copies the SDK binaries from `SDK\bin` to the output folder, and the second copies the project's `config.json` to the same place:

```cmd
xcopy /Y /D "$(SolutionDir)SDK\bin\*.*" "$(OutDir)"
xcopy /Y /D "$(ProjectDir)config.json" "$(OutDir)"
```

The SDK binaries are located through `$(SolutionDir)`, while the config file is located through `$(ProjectDir)`.

**Step 5: Select the runtime library.** The setting is at C/C++ → Code Generation → Runtime Library, and its value depends on the build configuration. Debug builds use Multi-threaded Debug DLL (/MDd). Release builds use Multi-threaded DLL (/MD).